**Briefing: listed details and vendor claims for the Third Bridge plugin**

An analyst who is looking at the Third Bridge plugin in the Claude marketplace can sort what is known about it into two groups: the details that are simply listed, and the statements that Third Bridge makes about its own product.

*Listed details.* The plugin's name is Third Bridge, and its tool list has exactly one item, `third_bridge_content_query`. The content that users reach through the plugin is the company's Library of expert content and data.

*Claims by Third Bridge.* The company makes three sets of statements.

1. On the Library: it is best-in-class and substantial, and querying it lets users refocus on extracting high-quality, reliable information.
2. On the mechanism: Third Bridge's MCP, the component that links language models to the company's database, works by instructing large language models (LLMs). In the company's words, it "systematically and securely instructs Large Language Models (LLMs) to query insights from our database into their systems".
3. On the results: using the MCP in this way streamlines the user's workflows and improves the user's output.

When the plugin is described to a colleague, the tool count and the tool name can be reported as plain facts of the marketplace listing. Words such as "securely", "systematically" and "best-in-class", along with the promised gains in workflow and output, belong to Third Bridge and are best passed on with that attribution.